If you're happy for Claude Code to look at your `.zshrc` and don't want to be asked about it, you can approve that one file read in advance. Pre-approvals are allow rules, kept in the `permissions` object of `settings.json`. The entry for this file is `"permissions": { "allow": ["Read(~/.zshrc)"] }`, and in `~/.claude/settings.json` it holds across every project you open.